**How do I look up one specific service account through the Claude API?**

*I've got the ID of a service account in our org and just want its details. Which call do I make?*

Use the Get Service Account endpoint of the Claude API. It fetches a single service account by ID:

```
GET /v1/organizations/service_accounts/{service_account_id}
```

Replace `{service_account_id}` with the account's ID, which has the form `svac_...`, and send the request to `https://api.anthropic.com`. A service account is a named non-human identity within your organization, and the call returns it as a `ServiceAccount` object. Authenticate with an OAuth access token that has the `org:admin` scope. The endpoint does not accept Admin API keys.